Analytics and reporting on Gem recruiting data in Claude are served by eight tools. Metrics are covered by `get_metrics_catalog` and `query_metrics`, and saved reports by `get_saved_report`. Dashboards have `get_dashboard` and `save_dashboard`, while widgets have `get_widget`, `save_widget` and `delete_widget`. Each of these is a tool of the Gem MCP, the connection described on Gem's plugin page in the Claude marketplace.